Claude Fable 5.2 is priced at $8 per million input tokens and $40 per million output tokens on Claude Platform. Both figures are double those of Claude Opus 5.6, which costs $4 for input and $20 for output per million tokens and is the model for long-running agentic coding and knowledge work. Before using either model, organizations on zero data retention should check the data retention requirements.